A nonprofit's executive director once received a staffing analysis that answered the wrong question and ended without any advice. Before trying again with Claude, he wants to know how it will go about the work.

The people-report skill in Anthropic's human-resources plugin, from the knowledge-work-plugins repository, tells Claude to follow five steps in order. First, it should understand what question he is trying to answer. Second, it should identify the right data, which can be uploaded, pasted, or pulled from an HRIS (a human resources information system that holds employee records). Third, it should analyze that data with appropriate statistical methods. Fourth, it should present findings with context and caveats. Fifth, it should recommend specific actions based on the data. The first and fifth steps address his two complaints. He starts the process with `/people-report` and a report type.